`page` is the optional string query parameter that moves through results on the Claude API's List Federation Rules endpoint, `GET /v1/organizations/federation_rules`. Its value is the opaque cursor from a previous response's `next_page` field. A null `next_page` means that no more results remain. Below, `$NEXT_PAGE` holds that cursor, and the bearer credential must be an `org:admin` OAuth access token, not an Admin API key.

```bash
curl "https://api.anthropic.com/v1/organizations/federation_rules?page=$NEXT_PAGE" \
    -H 'anthropic-version: 2026-10-21' \
    -H "Authorization: Bearer $ANTHROPIC_API_KEY"
```